**Retrieving managed agents with a gcloud access token**

When access goes through Google Cloud, the token for the `Authorization` header comes from `gcloud auth application-default print-access-token`. The project (`$ANTHROPIC_GOOGLE_CLOUD_PROJECT`) and the workspace (`$ANTHROPIC_GOOGLE_CLOUD_WORKSPACE_ID`) are written into the URL path instead of into headers. Put together, these pieces form the List Agents request of the Managed Agents beta on Google Cloud (Anthropic managed).

```bash
curl https://claude.googleapis.com/v1/projects/$ANTHROPIC_GOOGLE_CLOUD_PROJECT/locations/global/workspaces/$ANTHROPIC_GOOGLE_CLOUD_WORKSPACE_ID/invoke/v1/agents -H 'anthropic-version: 2026-10-21' -H 'anthropic-beta: managed-agents-2026-04-01' -H "Authorization: Bearer $(gcloud auth application-default print-access-token)"
```